**Worked example: preparing a request for B12 Website Generator**

Suppose the owner of a small bicycle repair shop wants a website and finds B12 Website Generator, a B12-powered plugin in the Claude marketplace (claude.com/marketplace/plugins/b12-website-generator). The shop and its details below are made up for illustration.

Before asking for anything, the owner gathers the two things that the extension requires in order to create a site: a name for the project or business, and a description of it. B12's listing suggests goals and structure as the kind of material that belongs in the description. The owner's notes might read:

- **Name:** Riverside Bike Repair
- **Description, goals:** explain the repairs on offer and encourage local riders to get in touch
- **Description, structure:** a home page, a services page and a contact page

A name alone would fall short, because the listing asks for the name along with the description. A description with no name would be incomplete for the same reason.

The owner does not have to choose among several listed tools, since the plugin lists exactly one, named `generate_website`.

As for the result, the plugin is described as using AI to generate and design the website and to write both its code and its copy (the wording on the pages). In this example the owner supplies the shop's name, aims and page plan, and the design, code and text are the parts that the plugin is described as producing. According to B12's listing, the site is created in seconds and is professional, engaging and user-friendly; those descriptions are B12's claims about its own product.